# Code review: an unattended test job that uses Claude Code

**The change under review.** A pull request adds a CI step and sets `permissions.defaultMode` in the repository's `.claude/settings.json`.

```bash
claude -p "run the test suite"
```

```text
"defaultMode": "bypassPermissions"
```

**Comment 1: the setting is ignored.** Claude Code doesn't honor `"bypassPermissions"` or `"auto"` as `defaultMode` when the value comes from `.claude/settings.json` or `.claude/settings.local.json`. With `"bypassPermissions"` there and no other settings file setting `defaultMode`, the session starts in Manual mode.

**Comment 2: deleting the line isn't enough.** For `claude -p`, as for Agent SDK runs, the built-in starting permission mode is `default`, which is Manual. Before v2.1.302, such runs could start in auto mode if they didn't fetch feature flags. Name the mode on the command line.

**Comment 3: use `dontAsk`.** This job only reads files and runs the tests. The `dontAsk` mode denies tool calls that need approval, so list the tools to pre-approve:

```bash
claude -p "run the test suite" --permission-mode dontAsk --allowedTools "Bash(npm test)" "Read"
```

Whatever isolation the CI runner already provides is sufficient for this command.

**Comment 4: the bypass route has requirements.** A fully unattended run takes the form `claude -p "<prompt>" --dangerously-skip-permissions`. It must run in a container, a VM, or the sandbox runtime, and as a non-root user on Linux and macOS. The few calls that would still prompt get denied in that `-p` run.

**Comment 5: cloud sessions differ.** They ignore both `dontAsk` and the bypass mode when those come from settings files.